On Amazon Bedrock `bedrock-runtime`, an earlier SDK version derives the request URL from fields in the body: `model`, plus `stream: true` for a streaming call. Adding the user profile ID manually as `user_profile_id` should therefore leave all other body content untouched. Two SDKs need extra care, since their option overwrites the entire body and you must supply all request fields again with the ID. Those are TypeScript, with `body`, and C#, with `MessageCreateParams.FromRawUnchecked()`.